When a mock interview app moves from small talk to technical questions, it appends a `developer` message that says to become more demanding. The OpenAI API permits such messages at any point in a chat. After the OpenAI SDK client is pointed at Claude, the developer needs to know where that late instruction ends up.

Anthropic's OpenAI SDK compatibility layer does not keep it in place. The layer gathers every `system` and `developer` message, joins them with a single newline (`\n`) between each, and sends the result as the top-level `system` field, ahead of all messages. This is called hoisting. An opening message "Be friendly." and a later "Be demanding." become `Be friendly.\nBe demanding.` at the very start. If the timing of the instruction matters, the native Claude API offers mid-conversation system messages for adding system instructions partway through a conversation.